`claude_chat_id` is a field of `GeneratedFileRetrieveResponse`, the Claude Compliance API object that carries metadata for a file the assistant created via tool use. It names the chat that the generated file belongs to. If several chats use the file, the field gives one of them. If no chat is recorded for the file, the value is null.

```
claude_chat_id: string or null
```